**Do plugins update silently in local Code sessions of Claude Desktop on 3P?**

They can. Starting with Claude Desktop 7.37095.0 on third-party (3P) deployments, Claude Code updates a plugin in a local Code session whenever that plugin's marketplace has auto-update switched on. The user gets no prompt beforehand and no notice afterward.

There is one exception that matters for administrators: marketplaces listed in `allowedPluginMarketplaces`. Claude Code leaves those alone, so if you pinned a marketplace there, it remains at the pin you chose regardless of this behavior.